To keep sensitive information out of Claude's memory when moving from another AI provider, edit the request before anything is exported, so that the other service leaves those items out. To retain a copy for your records, ask that service for a Markdown file of your memory, which works only if it supports generating files. Both options are adjustments to the recommended export prompt, the first step of Claude's experimental memory import on the web and Claude Desktop.